**Conductor in the Claude marketplace**

Conductor is listed among the plugins in the Claude marketplace on claude.com, where its purpose is given in one line: "Analyze your brand presence and sentiment in AI". It takes the form of an MCP server, meaning a server that offers a set of named tools through the Model Context Protocol, and its page carries an "Add to Claude" link.

According to the listing, the server retrieves proprietary performance metrics about a brand. Those metrics fall under three headings: visibility, sentiment and rankings. They cover two kinds of search, traditional search engines and AI search engines, so the server is not limited to AI results even though its one-line purpose mentions only AI.

The listing also says when the server should be used. It names three kinds of user request that call for invoking it:

1. share of voice
2. competitive benchmarking
3. AI search insights

Within those requests, the listing narrows the focus to three things that a user may be looking for: citations, brand mentions and market share. A marketer who asks how often a brand is mentioned or cited in AI search is therefore making the kind of request that the listing describes. So is an analyst who wants one brand benchmarked against its competitors on market share.